Every quarter, the team behind an astronomy trivia chatbot samples stored conversations to spot weak answers. They try entering 90 for the number of days transcripts are kept, and the value does not fit the template's constraint.

In the Enterprise Frontier Safeguards (EFS) CloudFormation template for Amazon S3 on Claude Platform, `TranscriptsExpiryDays` accepts a whole number from 1 to 28. The default is 28, and it is kept unless Anthropic gives another number. The team's sampling therefore has to happen within that window.

Review summaries follow the same number, or `ReviewExpiryDays` (the lifetime of review files) if that is shorter. An expired transcript becomes a noncurrent version, which expires 3 days later. Timing is not exact: S3 rounds each step up to the next midnight UTC and removes expired files in the background, so removal can lag.